**Q: Claude Code has CLAUDE.md, slash commands and skills. What can skills do that makes them worth having as a third option?**

Skills are the option that is automatic and task-specific at once. CLAUDE.md files need no action from you, but they load into every conversation, whatever the task happens to be. Slash commands have to be typed explicitly. A skill, which is a folder with a `SKILL.md` file of instructions, loads on demand when it matches your request, and Claude applies it without being told to. That combination suits something like a debugging checklist for a particular framework: you want it to show up by itself when you debug that framework and to stay out of unrelated conversations.